Your default workspace's encryption key matters to Claude Platform organization webhooks (beta, Claude API) when it encrypts an endpoint's name, description, or signing secret. Should the key fail under that condition, you might miss every event until the key works again. That includes `external_key.failed`, the event that would report your key management service refusing this very key.